A user who wants something to circulate or give a new hire, listing the regulators they watch, the reason for each and the underlying feeds, can accept a standalone watchlist memo that they can share and maintain. It is offered once the watchlist questions are finished, on the condition that no watchlist or prior gap analysis was uploaded. The offer comes from `/regulatory-legal:cold-start-interview`, the setup skill of the Regulatory Counsel plugin in Anthropic's claude-for-legal repository.